**Q: Our stack calls Claude through `bedrock-runtime`. What can we pick from if we want summaries generated while the conversation keeps running?**

That feature is background compaction, in beta on Amazon Bedrock (bedrock-runtime) under the `compact-2026-09-04` beta and reached through the InvokeModel API. Sixteen models are supported there:

| Family | Versions |
| --- | --- |
| Claude Fable | 5.2, 5.1, 5 |
| Claude Mythos | 5.2, 5.1 |
| Claude Opus | 5.6, 5.5, 5, 4.8, 4.7, 4.6 |
| Claude Sonnet | 5.6, 5.5, 5, 4.6 |
| Claude Haiku | 5.5 |

Watch the Mythos row. Claude Mythos 5 appears on the separate Amazon Bedrock list for this feature but is absent from the bedrock-runtime list, and Claude Mythos Preview is absent as well.